The portfolio-rebalance-review skill saves a portfolio to the analytics platform only with the advisor's agreement. Anthropic's Claude for Financial Advisors plugin, which contains the skill, has no tool that deletes a saved portfolio, so a save stays in the advisor's library. Claude is told to keep the request short and to state what would be saved, where, under what name, why, and that it stays, along with both possible answers, the no included. Announcing that a save is about to happen does not count as asking.